A `content_block_delta` event is where the Claude API's beta thinking estimate appears in a stream. After a request sends the `thinking-token-count-2026-05-13` beta header, an event that includes an estimate has this form:

```sse
event: content_block_delta
data: {"type":"content_block_delta","index":0,"delta":{"type":"thinking_delta","thinking":"","estimated_tokens":150}}
```

The `estimated_tokens` field sits inside `delta`, beside `type` and `thinking`. In this example the delta's type is `thinking_delta`, its `thinking` string is empty, and 150 is the approximate number of reasoning tokens since the previous estimate.